A Microsoft Store install of Claude Desktop has to be replaced if you want Desktop on Windows to use Microsoft's OpenSSH client for SSH sessions. Install Desktop with the download buttons on the Desktop page instead. This is the first step when Desktop shows messages such as `ProxyJump isn’t supported` or `Kerberos isn’t supported`, which indicate that it's connecting with its own built-in SSH client.